`allowed_callers: ["direct"]`, which lets Claude call a tool only directly, is mandatory for the `_20260209` versions of the Claude API's web search and web fetch tools on any Claude model that lacks support for programmatic tool calling. These versions otherwise default to being called from a code execution container. Leaving the setting out on such a model produces a validation error that says to set it.

```json
{"type": "web_search_20260209", "name": "web_search", "allowed_callers": ["direct"]}
```